Aiko runs a small game studio, and her sandboxed agent needs to fetch one build dependency that the sandbox refused. She wants to know how the agent should ask for access, and how much access it should ask for.

For NVIDIA OpenShell sandboxes, the `openshell-policy-advisor` skill in the anthropics/claude-quickstarts repository covers this. After a `policy_denied` failure on a request the task still needs, and after reading `/etc/openshell/skills/policy_advisor.md` and inspecting `http://policy.local/v1/policy/current`, the agent is told to submit the narrowest proposal and then wait:

```
http://policy.local/v1/proposals
/v1/proposals/{chunk_id}/wait?timeout=300
```

The first address receives the proposal. The second is the path the agent waits on, with `{chunk_id}` as a placeholder and `timeout` set to 300. For Aiko's build, the narrowest proposal covers the request that was denied. The retry comes only after approval with `policy_reloaded: true`.